Before a beekeeping supply store launches its assistant, an operations engineer lists every secret that the Go service needs. The API key is on the list. She isn't sure what the endpoint that receives agent notifications uses to tell real messages from forged ones.

The missing entry is `ANTHROPIC_WEBHOOK_SIGNING_KEY`. A Managed Agents webhook carries a signature, and `client.Beta.Webhooks.Unwrap` in Anthropic's Go SDK (beta namespace) verifies that signature with this key before returning the parsed event:

```go
event, err := client.Beta.Webhooks.Unwrap(rawBody, r.Header)
```

The arguments are only the raw body and the request headers, so the key's name does not appear in this line and is easy to leave off a checklist. It has a different job from `ANTHROPIC_API_KEY`, one of the credentials that `anthropic.NewClient()` resolves from the environment. The signing key is for checking webhook signatures. After verification, the handler switches on `event.Data.Type`.